To let a teammate call Claude in Amazon Bedrock over the bedrock-mantle endpoint, whoever administers the AWS account has to give them a role, meaning a set of permissions in that account. The role comes into being when the admin assigns the teammate a permission set in the account they'll use, and it takes the permission set's name. The admin builds that permission set in IAM Identity Center (AWS's sign-in service) and adds the AWS managed policy that allows calls to Claude, `AmazonBedrockMantleInferenceAccess`.